Cleanup day at a greeting-card text generator: an engineer deletes a retired cloud bucket from the alert handler's lookup table, reasoning that no Claude workspace points at it any longer.

The entry should stay while the bucket is `draining`. In customer-owned storage on Claude Platform, `draining` is the status of a bucket that workspaces have stopped using. Anthropic's daily check continues to cover it, so `external_storage.failed` and `external_storage.recovered` events can still name that bucket.

Those events arrive through organization webhooks (beta on the Claude API, header `webhooks-2026-10-07`), and only when the organization has them turned on. The first matching case decides access. An organization with HIPAA readiness enabled can't use them. One that can use customer-managed encryption keys already has them. Any other organization, including one with only customer-owned storage, requests access from its Anthropic account team.